A quiz tool that Sam is developing needs both the player's username and a model-written answer. He assumed that meant asking for them one after the other.

The Model Context Protocol (MCP) proposal SEP-2322 (Multi Round-Trip Requests, created 2026-02-03) shows a single `inputRequests` map carrying an elicitation request (`"github_login"`) alongside a sampling request, which asks the client for a model's message. The sampling entry `"capital_of_france"` uses method `sampling/createMessage` with the params `messages`, `modelPreferences`, `systemPrompt` and `maxTokens`. The client replies in `inputResponses` under that key with a `CreateMessageResult`:

```json5
"capital_of_france": {
  "role": "assistant",
  "content": {
    "type": "text",
    "text": "The capital of France is Paris."
  },
  "model": "claude-3-sonnet-20240307",
  "stopReason": "endTurn"
}
```

Sam's server can send both requests together under separate keys. The SEP is a Final, historical record, and the current MCP specification is authoritative.